**Can I extend a Claude file's expiry after uploading it?**

*I uploaded a document through the Files API in Java with a one-day lifetime, and now it turns out we need it for a week. I figured there would be an update call to push the date back.*

The expiry can't be changed once the file is uploaded. In the Anthropic Java SDK you set it with `expiresInSeconds` on `FileUploadParams` when calling `client.files().upload(...)`, and the value stays fixed for that file. Decide up front how long your messages will need to reference the document, because a message that references an expired file fails. The allowed range is 3,600 to 7,776,000 seconds (1 hour to 90 days), counted from the upload.